# Process as a Bottleneck: The DoorDash Account

When coding accelerates, the steps around it can become the constraint. DoorDash co-founder Andy Fang described this pattern to Boris Cherny in the Office Hours series, drawing on DoorDash's use of Claude.

The difficulty, Fang said, came particularly with user-facing features. A platform change or a code migration is a different case from a feature that depends on design and product agreement across functions. DoorDash had put product review, ship review and design review in place for good reason, yet at the new speed of work he called them a huge friction point.

Fang concluded that taking advantage of AI velocity is "not just an engineering problem, it's a whole company problem." Cross-functional leaders have to be brought in to change how they work. That includes being okay with product review working differently, and he went as far as asking, "Or do we even need to have product review?"

Design supplies his concrete illustration. Historically, an engineer had to spend a lot of time making a design pixel perfect. Fang called it really powerful when engineers instead bring a feature to a workable state and pass it to a designer who reaches pixel perfect self-sufficiently. DoorDash has generally found, he said, that a team or individual moves faster the more self-sufficient it is.

Removing process is not the whole of his position. He spoke of streamlining or reimagining it, with designers working directly in prototypes and in the code, and he acknowledged that some process exists for important reasons, such as compliance. For those cases his suggestion was to ask the team how agents could automate much of it or make it faster if the timeline is to shrink by 3x.